`package_skill.py`, the packaging script of the skill-creator guide in the plugin-dev plugin (anthropics/claude-plugins-official), automatically validates a skill before it packages anything. A skill is a package that extends Claude's capabilities, built around a SKILL.md file whose YAML frontmatter holds metadata. Validation happens as part of this command:

```bash
scripts/package_skill.py <path/to/skill-folder>
```

The checks cover four areas:

- YAML frontmatter format and required fields
- Skill naming conventions and directory structure
- Description completeness and quality
- File organization and resource references